A business executive sees an empty row next to "breach" in the table her legal team prepared and asks whether the company has just lost the lawsuit.

That is not what the row means. The `/claim-chart` skill in the Litigation Counsel plugin of Anthropic's claude-for-legal repository builds civil element charts, which match each thing a claim must prove against the evidence on hand, and it marks an element lacking proof with the state `gap`. Its civil-mode guardrails state that "gap" does not equal "case over." A gap is a lead, and the skill names three ways it can be closed: discovery, a declaration, or an expert report. As the skill puts it, "The chart shows where to dig." Her counsel's next step is to work out which of those routes could supply the missing proof.